Nineteen Zoom APIs for viewing webinars appear under two classic OAuth scopes, and the two lists hold identical entries in a different order. What separates the scopes is their stated reach: one says "View your webinars" and the other says "View all user Webinars". The first is `webinar:read` and the second is `webinar:read:admin`, according to `classic-scopes.md`, a reference file in the oauth skill of the partner-built Zoom plugin in Anthropic's knowledge-work-plugins repository on GitHub.